**`vertex.DefaultVersion` and `bedrock.DefaultVersion` in the Go SDK**

`vertex.DefaultVersion` and `bedrock.DefaultVersion` no longer exist in the Claude API Go SDK release for API version `2026-10-21`. Both identifiers are removed, so code that refers to either one has to drop the reference during the upgrade from API version `2023-06-01`. The same release sets a minimum language version too: it requires Go 1.25 or later.